The Allium plugin for Claude, which queries blockchain data, lists its contents in three groups. Six components come first: `allium-investigation`, `bridge-analysis`, `dashboard-design`, `data-matching`, `dex-analysis` and `explorer-visuals`. One command follows, `/allium-query`. The third group holds three agents, named `dashboard-builder`, `docs-expert` and `sql-expert`. These items appear under "What's included" on the plugin's Claude marketplace page.